While setting up an agent that resizes and tags photos for an online furniture catalog, a developer starts listing individual Google Cloud permissions for the program that will run the agent's commands on his servers. The list is guesswork.

One role replaces it. He is using a self-hosted sandbox in Claude Managed Agents (beta) on Claude Models on Google Cloud (Anthropic managed), where he writes the worker himself and it authenticates with Google Cloud credentials. Granting `roles/claude.user` on the project to the worker's Google Cloud identity covers every permission that a worker needs. Placement of those credentials takes care too: the worker executes the agent's tool calls locally, so he must keep its credentials where those tool calls can't reach them.